Transient errors are retried by Claude Managed Agents (beta) automatically, and the platform tells you when that happens. A session that is retrying emits `session.status_rescheduled`, while a retrying thread emits `session.thread_status_rescheduled`. For information about an error raised during processing, read the typed `error` object and its `retry_status`, both of which arrive in the `session.error` event.